**Does anyone have real numbers for what a small Claude agent job uses if the history is never trimmed?**

The Claude Cookbook tutorial on automatic context compaction (November 24, 2025) reported one such measurement. Its customer service agent ran on `claude-sonnet-4-6` through the Anthropic Python SDK's beta tool runner, without compaction, meaning the conversation history was never replaced by a summary. Processing 5 support tickets, each with 7 tool steps, produced these results:

- Turns: 37
- Cumulative input tokens: 204,416
- Output tokens: 4,422
- Total tokens: 208,838

The 204,416 figure is the sum of input over all 37 turns. The largest single request was the last one, at 9,475 input tokens.